# What the HIPAA configuration on Claude Enterprise covers

The unified HIPAA configuration is an organization setting on Claude Enterprise plans. It is for organizations that handle protected health information (PHI) and have a Business Associate Agreement (BAA) with Anthropic.

These products are included, and the configuration also restricts features in them:

- chat
- Claude Code (local mode)
- Cowork (local mode)
- unified Claude
- Claude Code cloud sessions
- scheduled tasks that run in the cloud
- Remote Control

Cowork in the cloud outside unified Claude is not included.

## The meaning of "(local mode)"

Two items on the list carry the label "(local mode)". The label means a local session, as opposed to a session that runs in the cloud. A local session runs in one of three places: Claude Code in the terminal, Claude Code in the Code tab of Claude Desktop, or Cowork in Claude Desktop. Cowork (local mode) therefore means a local Cowork session in Claude Desktop.

## Unified, earlier, or chat only

The unified configuration is not the only one in use. Some organizations have the earlier HIPAA configuration for Claude Code (local mode) and Cowork (local mode) instead. The setup for running Cowork (local mode) on members' computers applies to either one, and in that setup "the HIPAA configuration" refers to whichever the organization has.

Enabling HIPAA for chat only is a separate case. An organization in that state has neither the unified configuration nor the earlier (local mode) configuration.